Deploying a real-time AI workload to serverless GPU or CPU, and then operating it through REST, streaming, WebSocket or async endpoints, is the job that one Claude marketplace plugin says it covers. The plugin making that claim in its listing is Cerebrium Skills, which bundles the official Cerebrium agent skills with a hosted docs MCP (Model Context Protocol).